**What an internal 8D holds that a customer must not receive**

Unrelated nonconformance reports (NCRs) can turn up while searching a problem's history, and they do not belong in the 8D report that a customer receives. Labelled "other findings", they are one of six kinds of content to be held back, along with personnel, supplier identity, internal process detail, other customers and cost. This list of six comes from `redaction.md`, a reference file of the root-cause-capa skill in Anthropic's Claude for Manufacturing plugin.